**Is storage approval per organization or per workspace?**

Question: Planning a rollout to several workspaces. At what level does Anthropic approve using our own bucket, and how would I see a gap?

Answer: Either level is possible. Anthropic can approve customer-owned storage, called External Storage in the Admin API for Enterprise Frontier Safeguards (beta), for your whole organization or for chosen workspaces. Attaching a bucket to a workspace that the approval doesn't cover returns a 400 error with `error.details.error_code` set to `grant_required`, and nothing changes. The message says the workspace isn't approved to use External Storage. You can also see `grant_required` earlier, when registering or activating a bucket. Those steps involve no workspace, so the message there is about your organization's approval.